A slide may show `|` characters between values, use tab characters (`\t`) for spacing, have columns that fall out of line as content length changes, or arrange several text boxes to imitate a grid. Each of these points to text having been produced in place of an actual PowerPoint table object. The Pitch Agent's pitch-deck skill lists the four as failure indicators in its PowerPoint XML Reference, kept in the anthropics/financial-services repository.